**Claude Tag: decisions and open items from one thread**

Claude Tag can pull the decisions and the unresolved items out of a single Slack thread. In a channel Claude is in, post this in the thread you care about:

```text
@Claude what got decided in this thread, and what's still open?
```

The prompt confines the work to one thread and asks two questions about it. Claude reads the thread history and posts the recap there.